"Connect security agents to organizational context" is the enduring principle that Anthropic Deputy CISO Jason Clinton gives for the Plan stage of an AI-native software development lifecycle in his July 21, 2026 article. As the planning cycle compresses, he says, it is much more effective to bring security agents to where context already lives, such as chat threads, prior reviews and the codebase, than to force detailed documentation at stages that may no longer require it. Either way, agents need context outside the code itself.